**The three steps of a drain**

A drain, the graceful shutdown of a Claude Code self-hosted runner, proceeds in order:

1. The runner waits up to `--drain-wait-sec` seconds, `0` by default, for running turns to finish.
2. It terminates each session's process tree, including any command Claude was still running.
3. It runs the `post-session` lifecycle hook.

Step 2 has a gap: a process still running after its shell command exited isn't ended. Runners execute cloud sessions inside your network for self-hosted environments, a feature in public beta on Team and Enterprise plans.